`User.Read` is the permission that every Office app needs, with admin consent, when you register your own Microsoft Entra application to carry Amazon Bedrock sign-in for Claude for M365. The mail and calendar permissions apply only to Outlook. Excel, PowerPoint, and Word on the web need one more setting, a single-page application redirect URI on the registration:

```text
https://pivot.claude.ai/msal-redirect.html
```